**Where a Claude Managed Agents session does its work**

A session in Claude Managed Agents runs an agent configuration. This is a reusable, versioned definition that brings together the model, the system prompt, the tools, the MCP servers and the skills. Since the definition is reusable, a team can describe an agent once and run sessions from that description.

Among the tools available to an agent is the agent toolset, a built-in group of eight: bash, read, write, edit, glob, grep, web fetch and web search. The agent uses them in its sandbox, which is the place where tool calls execute.

Three hosting arrangements exist, and they differ in how much runs on your side:

- **Cloud sandboxes** are isolated Linux containers on infrastructure that Anthropic manages. The session's tools and code run inside them.
- **Self-hosted sandboxes** move the agent's tool calls onto your own infrastructure. Claude itself continues to run on Anthropic's side.
- **Self-hosted Claude Managed Agents** moves the entire service. You host the API, the agent loop, the storage and the sandboxes.

The second and third names are easy to confuse. A self-hosted sandbox relocates the execution of tools, while Self-hosted Claude Managed Agents covers all four components of the service.

For sessions that work on source code, GitHub access supplies two things. Repositories are mounted in the sandbox, and the GitHub MCP server handles pull requests. A coding agent therefore has the repository's files in the same sandbox where it uses grep, edit and bash, and it turns to the MCP server for pull request work.